An island-hopping ferry planner copies its conversation into a list so that a failed run can resume. Its first draft checked whether Claude was finished before saving anything, and so the last reply never reached the list.

With the streaming tool runner in the Claude API's Python SDK (`client.beta.messages.tool_runner(...)` with `stream=True`, a beta-namespace helper that executes tools), mirroring follows a fixed order for each yielded stream. The message from `stream.get_final_message()` is appended first as the assistant turn. Its `stop_reason` is examined second. Only `tool_use` and `pause_turn` mean the turn continues, and every other value means stopping right there.

```python
for stream in runner:
    message = stream.get_final_message()
    history.append({"role": "assistant", "content": message.content})
    if message.stop_reason not in ("tool_use", "pause_turn"):
        break
    response = runner.generate_tool_call_response()
    if response is not None:
        history.append(response)
```

The `break` comes before `generate_tool_call_response()` because that call executes the tools.